"Toolpath 40% computed" is what a furniture workshop's assistant returns when Claude Sonnet 5.5 calls its slow CNC planning tool. The developer meant the text as an interim note, with the real cutting plan to follow, but she sent it as a plain `tool_result` block.

On the Claude Messages API, that block ended the call. Async tools, which let a slow custom tool report its outcome later, use the `status` field of the block to decide whether a call stays open. The wording inside doesn't decide it.

- A block with `status: "running"` is a running result, and the call remains open.
- Any other `tool_result` block is a final result, and the call is over.

Her fix is to put `status: "running"` on the immediate reply and on every interim note, and to leave it off the block that carries the finished cutting plan.